**41 tools in 10 namespaces**

Forty-one MCP tools, grouped across 10 functional namespaces, make up the tool surface that Claude can call when working with GoodMem memory infrastructure. The areas they reach run from managing embedders and memory spaces to semantic retrieval, LLM and reranker registration, optical character recognition (OCR) and administration. This tool set comes with GoodMem, a plugin listed in the Claude plugin marketplace.